A data engineer's pull request is on its third round of automated review. She worries about two things: that a new fix will undo a choice she made deliberately in round one, and that she will wade through the same finding repeated in every round.

The qodo-pr-resolver skill, part of the Qodo plugin for Claude Code, has safety features for both concerns. The skill fetches Qodo's AI-generated review comments on the current branch's pull request so they can be fixed in the agent session. Oscillation prevention detects when a fix would reverse a prior decision, which is the back-and-forth she fears. Automatic deduplication handles findings that recur across multiple review rounds. Both are included in the skill, which she starts with /qodo-pr-resolver and uses interactively or in batch mode.